Prompt caching is applied automatically by the Claude Agent SDK to content that stays the same across turns of the agent loop. That content is the system prompt, the tool definitions and CLAUDE.md. Caching it reduces cost and latency for repeated prefixes. The behavior matters because the context window does not reset between turns within a session, so the same stable material is present turn after turn.